**Keeping future chats and coding sessions out of Claude's training**

A Claude Max user about to begin new conversations, or a new Claude Code session from that account, might want none of it used to train future models. Anthropic excludes new chats and coding sessions from future model training once a consumer user (Free, Pro, Max and similar plans) turns off the setting called "Help Improve Claude" under Settings > Privacy. The exclusion is not total, because conversations flagged by safety classifiers can still go toward Anthropic's trust and safety efforts.